"If I click this, does the real key vanish too?" asks a junior developer on a museum audio-guide project, hovering over **Delete encryption key** in the Claude Console.

It doesn't. With customer-managed encryption keys (CMEK), the key itself stays in your key management service (KMS), and Claude holds only a record pointing to it. **Delete encryption key** removes that record. Deleting the key in the KMS is a different action, and after it Anthropic can't recover the data the key protects.

Two rules govern the Console action. It is allowed only while no workspace uses the key, and an archived workspace still counts as using it. It also can't be undone. So the developer can delete the record if it was, say, created during setup and never attached, but not if any live or archived audio-guide workspace uses that key.